**Three environments: how many Helm runs?**

*We're redeploying the old self-hosted Claude Managed Agents release on Kubernetes with three sandbox environments, and the new release is stopped.*

Four in total. Deploy the server chart once, from the old archive's top directory:

```bash
helm upgrade cma-server kubernetes/server/chart --namespace cma-server -f cma-server-values.yaml --wait
```

After Helm succeeds, deploy the sandbox chart once per environment, substituting that environment's own Helm release name, namespace and sandbox values file:

```bash
helm upgrade cma kubernetes/chart --namespace cma -f cma-values.yaml --wait
```

Both commands use `--wait`, and the order is fixed. If you use autoscaling, the usual server `helm upgrade` doesn't start stopped servers, so follow the separate steps for autoscaled servers to start them.